Before the first deployment of a weekly sync, a developer at a ferry operator is sketching its order of steps. The sync labels Claude projects by route, and the draft jumps straight into a loop over projects, logging and skipping any call that fails.

The job should open with a different call. Route labels are project tags, each a tag key with a value, handled by the Claude Admin API in beta with the header `ce-project-tags-2026-10-09`. Code that uses these endpoints should begin every run by listing the organization's tag keys:

```text
GET https://api.anthropic.com/v1/organizations/apps/project_tag_keys
```

If this request comes back with a `404` error, the run should end there and not enter the loop. A successful response gives the sync the tag keys as they stand now, which helps because the names sent in `tags` must match each `key` exactly, including case.